**Two Views of a Game's Maps: /explain-map and /world-map Compared**

Maps are one of the areas covered by Living World Kit Lite for RPG Maker, the plugin that oasis-b lists in the Claude marketplace for RPG Maker MV and MZ projects. By the listing's account, the plugin also deals with events, switches, items, the database and the project's plugins, and it explains what it finds in the words of the RPG Maker editor. Two of its slash commands are devoted to maps, and they differ in how much of the game they take in.

| | `/explain-map` | `/world-map` |
|---|---|---|
| Scope | One map of the project | Every map of the game |
| What it covers | The map's events, its exits and what happens where | The maps and how they connect |
| Form of the result | A walk through the map | A diagram |

The `/explain-map` command is the close view. It walks through a single map of the RPG Maker project and describes the events on it, the exits from it, and what happens at which place. A developer who wants to understand one town or one dungeon map would choose this command.

With `/world-map`, the view widens to the entire game. The command draws all of the game's maps as a diagram and shows the connections between them. It suits a developer who wants to see how the maps link together rather than what happens inside any one of them.